The SSH or SFTP server check for the Claude Desktop older-servers change is a single `ssh` command, used by administrators of Claude for Government and Claude Desktop on third-party (3P). Run it from the users' network with the server's own name and port, and run it again after each change:

```bash
ssh -o "KexAlgorithms=-diffie-hellman-*,mlkem*,sntrup*" -o "HostKeyAlgorithms=-ssh-dss*,ssh-rsa*" -p 22 git.example.com
```

The server needs no change for chats and tasks if the result is a prompt to trust the server or enter a password, a successful sign-in, or `Permission denied` followed by sign-in methods such as `(publickey)`.